Can a volume be removed while its agent is paused? On a self-hosted Claude Managed Agents server it can, if the session that owns the volume has been terminated, archived, or deleted. An operator might pause an agent to investigate it and assume that every past session's files will stay until the work is done. That assumption fails for those three session states, because the `/workspace` volume of such a session can be lost at any moment and the pause doesn't guard it.